**Are the time filters only for List chats?**

*I believed `created_at.gte` and friends existed on the chat list alone, and that a single chat's messages couldn't be filtered.*

Get chat messages in the Compliance API (Claude Enterprise) takes range bounds as well: `gt`, `gte`, `lt` and `lte` on either `created_at` or `updated_at`, written as `created_at.*` and `updated_at.*` parameters. The `chat_messages` array is sorted by `created_at`, and `order` accepts `asc` or `desc`. This request asks for messages created from 09:00 onward, in descending order:

```bash
curl --fail-with-body -sS -G \
  "https://api.anthropic.com/v1/compliance/apps/chats/claude_chat_01H5CWunD7RpVJ5bHa8RCkja/messages" \
  -H "x-api-key: $ANTHROPIC_COMPLIANCE_ACCESS_KEY" \
  -H "anthropic-version: 2026-10-21" \
  --data-urlencode "created_at.gte=2026-04-10T09:00:00Z" \
  --data-urlencode "order=desc"
```